**Does applying a vault file also load its secrets?**

*I assumed that `ant apply` on a Managed Agents vault would create it with credentials inside, all from one YAML file.*

No. The file that `ant apply` reads for a vault, such as `vaults/team.yaml`, contains `display_name` and metadata only:

```yaml
# vaults/team.yaml
display_name: Team vault
```

Applying it with the `ant` CLI (2.18.0 or later) creates the container. A credential never belongs in that file, which is stored in your repo. Credentials have their own command, `ant beta:vaults:credentials create`. Location matters too: a filename never makes a vault, so a vault file kept outside `vaults/` needs `type: vault`.